**What an "Input validation error" result from an MCP tool means**

A client that calls an MCP tool and receives `Input validation error: Invalid arguments for tool example_search_users: query: Too small: expected string to have >=2 characters` has sent arguments that did not satisfy the tool's `inputSchema`. The message arrives in a result flagged `isError: true`, and it names the tool, the offending argument and the broken constraint. The tool's handler was never given those arguments. This rejection ahead of the handler is performed by v2 of the MCP TypeScript SDK, the package `@modelcontextprotocol/server`.